`description` and `metadata` are two optional body parameters of the Claude API's beta `POST /v1/deployments` endpoint, which creates a Managed Agents deployment (a configured instance of an agent). `description` explains what the deployment does and holds up to 2048 characters. `metadata` is a map of arbitrary string keys to string values, with a maximum of 16 pairs, keys of up to 64 characters and values of up to 512 characters.

```json
"description": "Summarizes open pull requests each weekday morning.",
"metadata": {"team": "platform", "purpose": "triage"}
```